**The `agent-memory-2026-07-22` beta header**

`agent-memory-2026-07-22` is the `anthropic-beta` value for memory store endpoints in Claude Managed Agents, the ones reached through `client.beta.memory_stores.*`. It replaces `managed-agents-2026-04-01` on those endpoints and is not added alongside it. The SDK sets the value automatically. A memory store request that carries both beta headers returns a 400 error.

```
anthropic-beta: agent-memory-2026-07-22
```